**Q: Inbox triage seems like an obvious agent, so I expect it's on launch-your-agent's interview menu. True?**

No. The examples bank of Anthropic's launch-your-agent skill for Claude Managed Agents puts it in a backlog of five ideas that are not yet validated against an official example, and it says not to offer them in the interview menu:

- Inbox triage: bucket emails, draft replies, never send
- Competitive / market watch: a weekly cited digest of competitor changes
- Support-ticket / review summarizer: cluster by root cause, top-3 fixes
- Research-to-brief: one question becomes a decision-ready brief with sources
- Investor update drafter: monthly metrics plus notes become an update draft

The examples the skill does offer come from its seven archetypes, each traced to an official Anthropic cookbook, doc or blog post.